**Q: I thought Anthropic's medication dosing prompt dealt only with children. Does any version handle a pregnant user asking about medicine for herself?**

Some do. The medication dosing block is system prompt text in `<medical_guidance>` tags, and it comes in versions by model. The blocks for Claude Opus 5.6 and Claude Sonnet 5.6 cover children's doses and also over-the-counter medicine warnings for people who are pregnant or breastfeeding. Your impression does hold for Claude Fable 5.2, whose block contains child-dosing guidance alone.

The Claude Opus 5.6 and Claude Sonnet 5.6 blocks word their pregnancy and breastfeeding instructions differently from each other. Pick the block by the model that your application calls, and copy it exactly as written.